A newly hired general counsel at a logistics company has just spent ten minutes answering setup questions about her contracts team, and she isn't sure what to ask for next. The Commercial Counsel plugin (`commercial-legal`, in Anthropic's claude-for-legal repository) plans for this moment. Its cold-start-interview skill writes a practice profile, the file that records the team's playbook, and then tells Claude to offer: "Want to see what I can help with?" On a yes, Claude is to show a specific, tailored list of what the plugin does best, not a generic template. The skill says this one offer solves the cold-start problem (the user doesn't know what to do first) and the value-prop problem (they don't know what the plugin can do). Had she named a concrete first task during the interview, the skill would have Claude skip the step.